To compare new regulations with internal policies, the regulatory-legal plugin in Anthropic's claude-for-legal repository keeps a record of which policies are indexed, the path where each is found and who owns it. Its profile holds those details under "Policy library". For the gaps that a comparison surfaces, the profile notes who does the triage, what SLA applies at each severity and which downstream owners (policy, product, training) are involved. That second set of details sits under "Gap response process".